The reg-gap-analysis skill in the ai-governance-legal plugin of Anthropic's claude-for-legal repository tells Claude to save its output as a dated markdown document. Inside that document is the remediation plan table, which lists each gap with its fix, owner, due date and status. After the analysis is saved, the table becomes a tracker, and its status entries are updated as items close.